A Message Batch, the unit of work in Claude's Message Batches API, is made up of a list of requests to create a Message. That list goes in the `requests` parameter at creation time. Every entry has two parts: `custom_id`, a unique identifier for the request, and `params`, an object with the standard Messages API parameters such as `model`, `max_tokens` and `messages`. One entry looks like this:

```json
{
  "custom_id": "product-description-1",
  "params": {
    "model": "claude-opus-5-6",
    "max_tokens": 1024,
    "messages": [{"role": "user", "content": "Describe a ceramic mug."}]
  }
}
```